An application that depends on an uploaded file, a skill, a batch or a Managed Agents resource from the company's original Anthropic organization will not find it after being pointed at the Anthropic-operated Claude API on Google Cloud. All of these remain in the old organization. If the application also uses a beta limited to selected organizations, matching access is needed on the new one. Both effects come from the separate organization that is created when setting up Claude Models on Google Cloud (Anthropic managed).